A lab manager is deciding how Claude should get at a service his group depends on. He has a key in hand and plans to drop it into a text file next to the analysis scripts, since that is how the group's old pipelines worked.

His first question should be whether the service has a connector. In Claude Science (in beta, on paid Claude plans), some services let you sign in through a connector. When one exists, it's the option to use, because a connector doesn't put an API key where code can read it.

The text file has the opposite property. Any code that can read it, a malicious package included, could send the key to any site it can reach, which is why keeping a key in a file isn't recommended.